# Worked example: a remote work question in Claude's enterprise search

When Anthropic introduced enterprise search for Claude on October 16, 2025, it illustrated the feature with an employee asking about the company's policy on remote work. Enterprise search lets Claude look across a company's connected data sources in one place.

**Where the question is asked.** Enterprise search is delivered through a dedicated project that the organization shares and that carries the company's name. Its custom prompts help Claude search the company's tools effectively, and it includes simple setup steps for connecting essential work apps. Once an admin has set it up and connected the tools, every person in the organization has access automatically.

**What the answer draws on.** In Anthropic's example, three kinds of material contribute:

- *HR documents in SharePoint.* The Microsoft 365 connector lets Claude search and analyze documents across SharePoint and OneDrive sites and libraries, a range that runs from project specifications to strategic plans. The employee does not upload files manually.
- *Email discussions in Outlook.* The same connector gives Claude access to email threads. More generally, Claude can analyze communication patterns there and extract insights about project status, client feedback or team alignment.
- *Team guidelines from various sources.*

**The result.** The employee gets one detailed report. It rests on the organization's collective knowledge rather than only on the files of the person who asked.

**Related uses.** Anthropic calls enterprise search particularly valuable for onboarding new team members. It also names strategic questions, such as analyzing patterns in customer feedback, and quickly identifying the right internal experts to consult on any topic.